**`claude plugin prune` without a TTY**

`claude plugin prune`, the Claude Code command that removes auto-installed plugin dependencies no longer needed, requires `-y` or `--yes` whenever stdin or stdout isn't a TTY (an interactive terminal). If the flag is missing in that situation, the command lists the orphaned dependencies, removes nothing, and prints this message:

```text
Not a TTY — run `claude plugin prune -y` to remove.
```